"Allow access?" and two buttons make up the whole mock-up that a designer drew for a knitting pattern library's approval step. People will see it when they register while adding the library's connector in Claude.

For signing in with Claude (a beta service, so details can change), this page is the permission screen, where a person lets an OAuth client such as Claude into their account. The connector's authorization server must show three details on it:

* The name of the client that is asking
* The host of that client's `redirect_uri`
* The email address of the person's account with the pattern library

The address has a protective purpose. Someone can trick a browser into logging in to the wrong account, for example with an emailed sign-in link, and the displayed email address lets the knitter notice that before allowing access.